# Worked example: interpreting the sender of four flagged messages

An analyst is learning to trace flagged messages read through the Safety Cases API (beta, part of the Compliance API). Each message belongs to a Safety Case, which Anthropic sends an organization to investigate, and each read reports the recorded sender in `actor`.

**Message 1, Claude Platform.** The `actor` is an `api_actor`. That type means a workspace key sent the request, so the analyst notes its `api_key_id`. A personal key or a user's sign-in would have produced a `user_actor` with `user_id` and `email_address`. A service account would have produced a `service_account_actor` with `service_account_id`.

**Message 2, Claude Platform on AWS.** The `actor` is a `federated_actor` naming the AWS caller. Its `subject`, the caller's identifier, is a role session's ARN ending in a name that looks like a colleague's. The analyst does not take the name as proof, since the caller might have chosen it. She records `provider.signed_principal`, the IAM principal's ARN that AWS signs.

**Message 3, Claude Models on Google Cloud (Anthropic managed).** Another `federated_actor` appears, naming the Google Cloud caller. She takes the caller's identifier from `subject` and the project's number from `provider.project_number`.

**Message 4, Claude Platform, from a Claude Managed Agents session.** She wants the session's ID. Normally she would read it from `details.content`, just as from a Transcript file. This read returns a 404 error, which happens for some messages from sessions on Anthropic's Claude Managed Agents service. She gets the ID from the Transcript file that Anthropic wrote to the workspace's Case bucket.